Tomasz, a data engineer, keeps a separate config file in each pipeline folder. When Claude moves between folders, he wants Claude Code to follow the new folder's file and forget the old one.

A CwdChanged hook in Claude Code, which runs when a shell command in the main conversation changes the working directory, can print a `watchPaths` field in its JSON output. The value is an array of absolute paths, and it replaces the dynamic list of files that the FileChanged event watches:

```json
{ "watchPaths": ["/Users/tomasz/pipelines/sales/.env"] }
```

The new array does not add to the earlier one; it takes its place. An empty array, `{ "watchPaths": [] }`, clears the dynamic list, which is the usual move on entering a new directory. Files named in his `matcher` configuration remain watched whatever the hook returns.